An engineer at a game studio, Jonas, blocks his agent's sandboxed commands from reading a large assets folder but wants one subfolder of level scripts left readable. He put the block in one place and the exception in another. After an upgrade, the scripts can no longer be read.

Jonas uses the Claude Agent SDK for TypeScript, where sandbox rules can come from the `sandbox` option or from inline `settings`. His block is in the option's `denyRead` list, and his exception is an `allowRead` entry in inline `settings`. Release 0.3.345 changed this case: an inline `settings` `allowRead` entry that falls inside the `sandbox` option's `denyRead` no longer applies.

The fix is to list the scripts subfolder in the `sandbox` option's own `allowRead`, alongside the `denyRead` that covers its parent.